Greenhouse growers use an irrigation planner built on the Claude API. Its developer has a Python script that pulls the week's forecast from a weather service and installs a small plotting library on first run, and she wants Claude to execute that script as part of a packaged workflow.

Agent Skills, folders of instructions, scripts and resources that Claude uses through the Messages API, fit the packaging goal, but this script needs two changes first. Skills run inside the code execution container. That container has no network access, so the forecast call cannot be made from the Skill, and her backend has to fetch the data and send it in the request. Packages cannot be installed at runtime either, so the script must rely on pre-installed ones.

The environment is also isolated. Each request gets a fresh container unless she specifies the ID of an existing container.